# The Configure page in Claude Tag: what a channel manager sees

Claude Tag is Claude working inside Slack. On the Enterprise plan, an organization can name channel managers, who are members of the Claude organization allowed to set up Claude in specific channels without holding the Owner role. A channel manager must also belong to the channel in Slack.

Most of a manager's work happens on the channel's Configure page. The page is hosted on claude.ai, and any reply from Claude carries a **Configure** link that opens it. Its content is divided into tabs, and what appears depends on who is looking:

| Viewer | What appears |
| :- | :- |
| Manager of this channel | The **Default model** card on **General**, plus the repository and access bundle cards on **Tools and access** |
| Member without the role | None of those cards |
| Owner or Claude Tag admin | An additional **Admin** tab |

A Claude Tag admin is a member whose custom role includes the **Claude Tag Admin** permission. The **Admin** tab contains a **Channel settings** card, which carries some, not all, of the settings that admin settings hold for that channel scope.

The **Default model** card decides which model new threads in the channel begin on. A manager picks only among the models the organization allows. Selecting **Inherit** leaves the workspace or organization default in place.

Managers can also open `claude.ai/admin-settings/claude-tag`, where the channels assigned to them are listed. Organization and workspace settings there are read-only for them.